The maintainer of a Go service that writes real-estate listings wants Claude to consult a second model, and asks which client method and flag the request needs.

That capability is the Claude API's advisor tool, a server-side tool in beta. In the Go SDK it is used through `client.Beta.Messages.New` with `anthropic.BetaMessageNewParams`, and the request needs the beta flag in `Betas`:

```go
response, err := client.Beta.Messages.New(ctx, anthropic.BetaMessageNewParams{
    Model:     "claude-sonnet-5-6",
    MaxTokens: 4096,
    Betas:     []anthropic.AnthropicBeta{anthropic.AnthropicBetaAdvisorTool2026_03_01},
    Tools: []anthropic.BetaToolUnionParam{
        {OfAdvisorTool20260301: &anthropic.BetaAdvisorTool20260301Param{Model: "claude-opus-5-6"}},
    },
    Messages: []anthropic.BetaMessageParam{
        anthropic.NewBetaUserMessage(anthropic.NewBetaTextBlock("Write a listing for a two-bedroom loft")),
    },
})
```

The messages and tools use the beta types as well. The top-level model is the executor and the tool's model is the advisor, which must be greater than or equal to the executor. An invalid pair returns a 400 error. No `tool_result` is sent back for this tool.